**Q: What's the "missing login page" story that CodeRabbit's David Loker tells?**

It is his personal example of an implicit assumption, meaning a requirement that a developer never states. Loker, CodeRabbit's VP of AI, was building a memory system on a side project and spent hours iterating with a coding agent until everything ran. When he asked how to use it, the instructions told him to pass in a user token, but no login page existed. He had specified that the system required users and never said they needed a way to sign in. More gets built on top before such a problem is found, he noted in Anthropic's May 27, 2026 article, concluding that "in AI workflows, late validation can be very expensive."